A developer at a travel agency wrote a packaged itinerary workflow that fetches exchange rates and installs a helper library. It runs on her laptop, and she wants to reuse it in a backend service and in colleagues' chats.

Her package is an Agent Skill: a bundle of instructions, metadata and optional scripts that Claude loads when relevant. The runtime a Skill gets depends on the surface where it runs, so she should plan per surface. Claude Code gives Skills full network access and discourages global package installs. The Claude API gives no network access and no runtime package installation. On claude.ai, user or admin settings decide whether access is full, partial or absent. Her workflow can fetch rates in Claude Code, but a Claude API version has to work offline with pre-installed packages.